A Python process that serves a self-hosted Claude Managed Agents environment (beta) with its own tools needs a way to exit, because the worker loop runs indefinitely. The pattern wraps the loop in an asyncio task, registers `task.cancel` for `SIGINT` and `SIGTERM`, and suppresses `asyncio.CancelledError` while awaiting. The tool list pairs `beta_bash_tool` with a function decorated by `@beta_async_tool`, and the environment key authenticates `AsyncAnthropic`. The class running the loop is `EnvironmentWorker`.

```python
import asyncio, contextlib, signal
from anthropic import AsyncAnthropic, beta_async_tool
from anthropic.lib.environments import EnvironmentWorker
from anthropic.lib.tools.agent_toolset import beta_bash_tool


@beta_async_tool
async def get_order_status(order_id: str) -> str:
    """Return the status of an order."""
    return f"Order {order_id}: shipped"


async def serve(environment_id: str, environment_key: str) -> None:
    async with AsyncAnthropic(auth_token=environment_key) as client:
        worker = EnvironmentWorker(
            client,
            environment_id=environment_id,
            environment_key=environment_key,
            tools=lambda env: [beta_bash_tool(env), get_order_status],
        )
        task = asyncio.create_task(worker.run())
        loop = asyncio.get_running_loop()
        loop.add_signal_handler(signal.SIGINT, task.cancel)
        loop.add_signal_handler(signal.SIGTERM, task.cancel)
        with contextlib.suppress(asyncio.CancelledError):
            await task
```